**Q: Our developers leave the Claude Code CLI running all day. When will they pick up a setting I changed on the Claude for Government Config page?**

The Claude Code command-line tool applies its Config settings at two points: when it starts up, and on an hourly poll. A developer who launches the tool after your change gets the settings at startup, while someone who leaves it open gets them through the poll that runs every hour. As the administrator, you don't have to push anything once the change is saved. This differs from Claude Desktop, where most changes wait for a restart that the application prompts the member to perform.